**Troubleshooting local scheduled tasks in Claude Code Desktop**

Local scheduled tasks start Claude sessions on your own machine on a schedule. These entries cover problems with creating and running them.

**The sidebar has no Scheduled entry.** Check the sidebar's **More** menu in the **Code** tab. If you see **Routines**, your app uses the feature's earlier name: click **Routines**, then **New routine**, and fill in the full-page form. Cloud scheduled tasks were formerly called routines, and the **Scheduled tasks** page lists them together with local tasks.

**New task opens a menu and not the dialog.** When the menu offers **Set up manually**, select it to reach the **New scheduled task** dialog.

**Only on this computer can't be turned on.** This switch, on the **General** tab under **Advanced settings**, is what makes a task run locally. A repository, a GitHub event trigger or an API trigger makes the task a cloud scheduled task, so clear whichever one is set.

**Create is unavailable.** Select a folder in the **Local folder** row, because the button stays unavailable until one is picked. When you click **Create**, Desktop asks you to trust the folder if it is not yet trusted.

**The task didn't fire at its scheduled time.** A local task fires only while the app is open and the computer is awake. A closed session is not the cause, since local tasks need no open session, and they persist across restarts. For work that has to run while the computer is off, use a cloud task, which can also start on API calls or GitHub events.